An in-house counsel at a logistics company is bothered by a community skill that keeps acting on its own, without her calling it. She wonders whether turning the skill off will also stop that automatic behavior.

It will, when she uses `/disable` from the legal-builder-hub plugin in Anthropic's claude-for-legal repository. Some community skills ship hooks, which are automatic triggers defined in `hooks/hooks.json`. If the skill has that file, `/disable` renames it to `hooks.json.disabled`, in addition to renaming the skill's `SKILL.md` to `SKILL.md.disabled`.

The two renames do separate jobs. The `SKILL.md` rename keeps Claude from discovering the skill as active, and the hooks rename ensures that no automatic triggers fire while the skill is disabled. The second step is conditional: it applies only to skills that ship hooks in `hooks/hooks.json`.